**`get_current_datetime`: a Python date/time tool for Claude**

`get_current_datetime` is an example tool function, a Python function that Claude can call, used with Claude on Google Cloud's Vertex AI. It returns the current date and time as a string. The `date_format` parameter controls how the date appears and defaults to `"%Y-%m-%d %H:%M:%S"`. An empty format raises a `ValueError` with the message "date_format cannot be empty".

```python
from datetime import datetime

def get_current_datetime(date_format="%Y-%m-%d %H:%M:%S"):
    if not date_format:
        raise ValueError("date_format cannot be empty")
    return datetime.now().strftime(date_format)
```